A day or more can vanish after the simulations are finished, spent collecting scores, explaining the reasoning in writing, laying out a table and preparing for the question "what if cost mattered more?" That estimate comes from the trade-study-report skill in the Claude for Manufacturing plugin, which treats the engineer's analysis as the expert work and the memo as assembly. The skill does the assembly portion and leaves the simulations with the engineer.